Adding automated tests to several hundred screens of a fitness app will not fit in one conversation. The developer has been slicing the job by hand into tiny unrelated prompts, worried that a model would lose its place in a longer effort.

Claude's latest models, such as Claude Opus 5.6, handle long-horizon tasks, meaning work that stretches over extended sessions, with strong state tracking. They stay oriented by making incremental progress, advancing steadily on a few things at a time rather than attempting everything at once.

The capability shows especially across multiple context windows or task iterations, where Claude works on the task, saves the state, and continues with a fresh context window. The developer can hand over the whole project, have Claude record progress in files such as `progress.txt` and `tests.json`, and tell each new window to review them along with the git logs.